An app whose main session cookie is `SameSite=Strict` can add Sign in with Claude (Claude Platform, beta) without loosening that cookie. The back end does need to recognize the browser when `auth.claude.com` redirects it back, so that it can find the `state`, `nonce` and code verifier, the random values it stored for that sign-in. A separate cookie can do this job. Since it has to be delivered on that redirect, the sign-in cookie is set to `SameSite=Lax`.